**I'm new to this. Where does my API key go when I open a Managed Agents session event stream on the Claude API?**

Put it in the `Authorization` header as a bearer token, meaning the word `Bearer`, a space, and then the key. Anthropic's example for the beta Stream Events endpoint does exactly that:

```bash
curl https://api.anthropic.com/v1/sessions/$SESSION_ID/events/stream \
    -H 'anthropic-version: 2026-10-21' \
    -H 'anthropic-beta: managed-agents-2026-04-01' \
    -H "Authorization: Bearer $ANTHROPIC_API_KEY"
```

Here the key is read from the `ANTHROPIC_API_KEY` environment variable, so the header that gets sent is `Authorization: Bearer` followed by your key. This applies to requests made to `api.anthropic.com`. On Claude Platform on AWS the example signs requests with SigV4, and on Google Cloud (Anthropic managed) the bearer token is a Google Cloud access token.